A valuation workbook has to update when its user changes an assumption, and a figure calculated in Python and pasted in as a number will not. For that reason, projections, margins, discount factors, present values and sensitivity cells in a Discounted Cash Flow model must all be live Excel formulas. In openpyxl terms, `ws["D20"] = "=D19*(1+$B$8)"` is accepted and `ws["D20"] = calculated_revenue` is rejected. Anthropic's financial-services repository sets this out in its dcf-model skill as the non-negotiable "formulas over hardcodes" rule.